Priya runs a small software consultancy and keeps wondering whether the AI tools she sees people make in her own city resemble what people elsewhere are making with the same model. Her instinct is that a shared tool should produce fairly similar products everywhere.

A Code with Claude session took up that assumption directly. It was titled "Same model, three different worlds: Japan, India, Australia", and Anthropic's description of it sets out the premise: "Claude is identical in Tokyo, Mumbai, and Melbourne, but what gets built with it looks completely different." In that framing the model stays constant across the three cities, while the output of local builders varies. The session was built around the contrast, with three builders from local Claude communities billed to compare what they see in their own scenes.